Awaiting `list()` directly, in Anthropic's beta Rust SDK for the Claude API, returns a single page of results and nothing further. The SDK can retrieve the remaining pages for you. Replace the `.await` after the `list()` call with `.auto_pager()`, then write a loop around `try_next().await?` to read the results while the SDK fetches every page.